Filling in settings for a climbing gym's class finder, a Go developer lists the model, the token limit, the messages and the iteration limit in one flat struct literal. That layout does not match the type that the Anthropic Go SDK's beta tool runner, its automatic tool use loop, expects.

`anthropic.BetaToolRunnerParams` has two levels. `Model`, `MaxTokens` and `Messages` are nested inside the `BetaMessageNewParams` field. `MaxIterations` stays outside, next to that field at the top level:

```go
params := anthropic.BetaToolRunnerParams{
    BetaMessageNewParams: anthropic.BetaMessageNewParams{
        Model:     "claude-opus-5-6",
        MaxTokens: 16000,
        Messages: []anthropic.BetaMessageParam{
            anthropic.NewBetaUserMessage(anthropic.NewBetaTextBlock("Which beginner classes run on Saturday?")),
        },
    },
    MaxIterations: 5,
}
```

The fix is to move three of the four settings down one level and leave `MaxIterations: 5` where it is. The finished `params` value becomes the second argument to `client.Beta.Messages.NewToolRunner`, after the slice of tools.